The `input` field of the `server_tool_use` block emitted for the advisor tool (Claude Messages API, beta header `advisor-tool-2026-03-01`) is always empty. The executor, the model performing the task, therefore can't pass anything to the advisor model through it. The server builds the advisor's view from the conversation transcript.

```json
{"type": "server_tool_use", "id": "srvtoolu_abc123", "name": "advisor", "input": {}}
```